Whether a change to Claude Code's Discord channel plugin needs a restart depends on what changed. An access policy update made with `/discord:access` works at once, because `access.json` is read again for each inbound message. A new bot token does not, since the server loads `.env` a single time at boot; the user must restart the session or run:

```
/reload-plugins
```

Claude is instructed to point out this requirement after it saves a token, a rule set by the `/discord:configure` skill.